The first message to Anthropic support matters most when a Claude or Console issue is being reported on behalf of someone else. It should contain three things: the affected person's work email address, any error messages or screenshots, and when the issue started. Supplying these details at the outset avoids an extra round of questions from the support team.